**Keeping an unchecked URL or payee out of a risky step**

A payee, address, or URL in Claude's tool call shouldn't be used as given when the step is a deploy, refund, or payment. Two designs avoid that. One compares the value with a list that the application maintains, as in this Python helper:

```python
def is_allowed(url, allowed_urls):
    return url in allowed_urls
```

In the other, the tool accepts just an ID and the application finds the value in its records. Both are recommended for Claude Messages API applications that use async tools, where Claude continues working while a slow call's result is pending.